Preparing a slide on AI in customer service, a business school lecturer wants the top-line numbers from one company's story and needs to quote them correctly. She chooses Decagon, a software platform that uses Claude to create AI agents for customer support.

Anthropic's Decagon case study opens with two headline figures. One is 98% positive developer feedback on AI comments. The other is a 70% reduction in over-inferencing rates. On her slide she writes both with their labels intact: "98% positive developer feedback on AI comments" and "70% reduction in over-inferencing rates." The labels matter because each percentage measures a different thing, and the 98% refers to feedback from developers. She credits both numbers to Anthropic's case study.